After a reorganization at a travel-itinerary startup, the former platform owner went from organization admin to developer on Claude Platform. The next day he could open only one of the six project areas the team had created, while his newly promoted successor could open them all.

These areas are workspaces, which split an organization's API usage by project or team, and the behavior is expected. When an organization admin or billing member is demoted to user or developer, they lose access to every workspace except those where they were manually assigned a role. He had a manual assignment in just one.

Promotion works in the other direction: a member raised to the admin or billing role gains access to all workspaces automatically. To restore his access to the itinerary projects he still works on, the team adds him manually to each workspace and assigns a role such as Workspace Developer.